**Questions about what the server supplies in a commerce agent**

The answers reflect Anthropic's guide to commerce agents from September 2, 2026.

*Does the model write the details on a product card?*
No. Presentation tools, the tools that render UI components, take IDs, and the server fills in the product, order, or change records. A card shows only records the server itself filled in.

*Can a subagent widen what the merchant agent is allowed to edit?*
It cannot. The rule that writes and renders accept only server-issued IDs extends to delegates. The merchant analysis subagent reads data, yet nothing it reads joins the set of IDs the agent may write to.

*Who words a fee disclosure?*
The server does, using approved copy for every word. The model's part in fees, disclosures, and other regulated content is choosing which product to disclose. Evals check the rendered strings byte for byte.

*Could the merchant agent edit those fees?*
The same fee fields are on the merchant agent's protected list, which means neither the consumer side nor the merchant side can change or paraphrase them.

*How do remembered facts reach the model?*
They arrive in three layers. A small fixed set is present on every turn, for example an operator's store and role or a shopper's default store and fulfillment preference. Facts relevant to the current request are pre-fetched by the same signals that pre-load a skill, so a campaign question pulls the operator's usual metrics and a shoe search pulls sizes and brand preferences. The rest waits behind a lookup tool.

*Where in the request does memory go?*
All of it goes in the session segment, which holds per-user context and sits below the global cache breakpoint.